# Environments in Claude Managed Agents

Claude Managed Agents is Anthropic's hosted agent harness, and an environment is its description of where sessions run. One environment is created once and then referenced by many sessions. Sharing the definition does not mean sharing a machine: every session receives its own fresh, isolated container, and sessions have no filesystem in common. Environments carry no version history, so a team that mutates one has to keep its own log of changes.

**Hosting.** `config.type` takes `cloud` for an Anthropic-managed sandbox or `self_hosted` for your own infrastructure, run through `ant beta:worker`.

**Packages.** `config.packages` pre-installs dependencies and caches them across sessions. Six managers are available, and they run in alphabetical order: `apt`, `cargo`, `gem`, `go`, `npm`, `pip`. Versions can be pinned, as in `pandas==2.2.0` or `express@4.18.0`.

**Networking.** The default for `config.networking` is `unrestricted`, which gives full outbound access minus a safety blocklist. The alternative, `limited`, is recommended for production as the least-privilege choice. It permits only the entries in `allowed_hosts` (bare hostnames or `*.wildcard` patterns, written without a scheme) and adds two booleans, `allow_mcp_servers` and `allow_package_managers`, each false by default. Combining `limited` with `packages` requires `allow_package_managers: true`; without it the request fails with a 400. These settings have no effect on the `web_search` and `web_fetch` tools, because those run on Anthropic's servers instead of in the sandbox. They are restricted per tool with `allowed_domains` or `blocked_domains`.

**Lifecycle.** An environment can be listed, retrieved, archived or deleted. Archiving makes it read-only while running sessions continue. Deletion succeeds only when no sessions reference it. Its `name` must be unique within the organization and workspace.